# Worked Example: Receiving Audio on a Headless Linux Bot

Suppose a bot built with the Zoom Video SDK for Linux runs on a headless machine and must process the session's PCM audio. The video-sdk/linux skill of the partner-built Zoom plugin, in the anthropics/knowledge-work-plugins repository, supplies each piece. Here `video_sdk_obj` is the initialized SDK object and `session_context` is the `ZoomVideoSDKSessionContext` that will be passed to `joinSession`.

First, configure media on the context. The skill connects audio, keeps it unmuted, turns on local video and enables `autoLoadMutliStream` (spelled "Mutli" in its code). Since the machine is headless, it also creates a virtual speaker, which is attached before the join call.

```cpp
session_context.autoLoadMutliStream = true;
session_context.videoOption.localVideoOn = true;
session_context.audioOption.connect = true;
session_context.audioOption.mute = false;

ZoomVideoSDKVirtualAudioSpeaker* vSpeaker = new ZoomVideoSDKVirtualAudioSpeaker();
session_context.virtualAudioSpeaker = vSpeaker;
```

Next, in the bot's `IZoomVideoSDKDelegate` subclass, start audio from `onSessionJoin()`. The helper pointer is null-checked, and `startAudio()` comes before `subscribe()`.

```cpp
virtual void onSessionJoin() override {
    IZoomVideoSDKAudioHelper* audioHelper = video_sdk_obj->getAudioHelper();
    if (audioHelper) {
        audioHelper->startAudio();
        audioHelper->subscribe();
    }
}
```

Finally, decide which stream to process. Everyone's audio combined arrives in `onMixedAudioRawDataReceived`, where three getters expose the PCM data:

```cpp
virtual void onMixedAudioRawDataReceived(AudioRawData* data_) override {
    char* buffer = data_->GetBuffer();
    unsigned int len = data_->GetBufferLen();
    unsigned int sampleRate = data_->GetSampleRate();
    // Process PCM audio
}
```

If the bot needs each participant separately, it handles `onOneWayAudioRawDataReceived(AudioRawData* data_, IZoomVideoSDKUser* pUser)`, which delivers one user's audio together with that user.